A notification that appears in the frontend of the email-agent demo (anthropics/claude-agent-sdk-demos, TypeScript) is the last step of a chain described in its Listeners specification. Just before it, a listener's handler filtered the event data and called context methods such as `notify` or `starEmail`. That handler ran on the next email sync after the listener, an event-driven script, had been registered for its event, for example `email_received`. Registration followed the agent writing the listener file and the backend's file watcher detecting it. The class that loads the detected file is `ListenersManager`.